**Where did Cowork's Global instructions go? I can't find them now that chat and Cowork are merged.**

They are now part of **Instructions for Claude**, which is under **Settings > Your Claude** in the unified Claude experience, the version in which chat and Claude Cowork share one conversation. That setting holds the preferences that apply to every conversation you have with Claude.

Since Cowork's **Global instructions** are included in it, open the setting and check that the instructions are what you want. Something you originally wrote with Cowork tasks in mind now sits in a setting that covers all conversations, quick questions included. If a line really describes steps for one kind of task, such as formatting a weekly report, a skill is the better home for it.